**Can Claude be trained on our own examples to write better legal summaries?**

*We've tuned our prompts for weeks and the summaries still don't match what our lawyers want. Can Claude learn from our material instead?*

Yes, through fine-tuning, provided you work through Amazon Bedrock, which is currently the only place it is available. Fine-tuning is an advanced technique for improving how Claude generates summaries, and one of the strategies to consider beyond standard prompt engineering in complex scenarios. You train Claude on a custom dataset that reflects your particular legal summarization needs, and the model adapts to your use case. That dataset pairs original legal documents with summaries you have corrected, drawn from cases where Claude's summaries were inadequate.